At a wind-farm operator, a service condenses turbine vibration logs into morning summaries with Claude on Azure. The network engineers keep the company's back-end systems on an internal network and ask that the model endpoint not be the one exception. The developer's first idea is to write a small proxy that filters callers.

Claude in Microsoft Foundry has a direct option for restricting network access: add the Foundry resource to a private network, that is, an Azure Virtual Network. The thing being placed in the network is the resource, the upper level of Foundry's hierarchy that carries security and billing configuration. Deployments, the Claude model instances that the API calls, are created within it.

Microsoft describes the procedure at `https://learn.microsoft.com/en-us/azure/foundry/how-to/configure-private-link`. The step is optional and is meant for teams that want to limit network access.